A staff engineer drafting guidelines for his company's coding agents is stuck on a basic question: what should the agent hand back when it finishes? The Datadog team, which built Temper to run agent-written specifications, splits its recommendation by type of work. For control logic, agents should emit specs, not code. For arbitrary code, the team recommends proof carrying.

The team also says to put compilation and proof outside the LLM, the large language model behind the agent. The spec is handed to a deterministic kernel "so the artifact that gets verified is the artifact that runs." In Temper, the specification is both what gets proved and what gets executed, so there is no drift between what was verified and what is running. His guidelines can therefore name two outputs, and assign compiling and proving to a system separate from the model.